Anselm, a project coordinator at a construction company, cleared out old apps on his Google Account's third-party connections page and removed one too many. His Claude app now asks him to log in, and he wonders whether he needs IT to reinstall it.

His company deploys Claude Desktop on 3P with Google Cloud's Agent Platform (formerly Vertex AI) and uses in-app Google sign-in, which stores a Google refresh token, the credential that keeps him signed in. Removing the app on that page revoked the token. Whenever the stored refresh token is revoked or expires, Claude Desktop shows a **Sign in again** prompt. Clicking it reopens the Google consent flow in the browser, which Anselm can complete himself.

The same prompt appears at expiry, which recurs for organizations that enforce a Google Cloud session length of a few hours or less.